Saturday night, customers of a wedding-album layout service report that their jobs never start, yet the logs show no failed requests. The Claude agent's image commands run on the company's own servers.

This symptom matches how self-hosted sandboxes work in Claude Managed Agents (beta, header `managed-agents-2026-04-01`). A `self_hosted` environment is a work queue served by your worker process, and a session stays queued rather than failing when no worker is connected.

Monitoring and troubleshooting self-hosted workers includes three activities: reading the queue depth, stopping sessions and workers cleanly, and fixing common failures. The on-call developer starts with queue depth to see whether work is waiting. A `workers_polling` value that stays at 0 is also a cue to troubleshoot. If a server has to be restarted, its sessions and worker should be stopped cleanly.